**Product designer, not an engineer. Why do my developers care so much about how fast Claude *starts* answering?**

They are talking about time to first token (TTFT), which measures how long a language model takes to generate the first piece of its output after receiving a prompt. A lower TTFT means the model can begin its response sooner, and that makes the experience more seamless and engaging for the person waiting. It's an important indicator of responsiveness, particularly for chatbots, interactive applications, and real-time systems, where users expect quick initial feedback. If your product built on Claude is one of those, TTFT is relevant to the experience you're designing.